**3.0.0: release date and two firsts**

Version 3.0.0 of the Claude Enterprise MCP tunnel stack came out on December 15, 2026. It marked two firsts, one for each deployment method. For Helm, it was the first published release of Helm chart 3. For Docker Compose, it was the first published release of the reference Docker Compose file. Chart 3.0.0 is also the minimum version that Anthropic supports.